Matching usage or cost figures to individual users in the Claude Enterprise Analytics API often means reading an email field from the per-user reports. With `anthropic-version: 2026-10-21`, that field is `actor.email_address`, because `actor.email` is gone from both reports. Code that parses activity summaries needs an update too: it should read `data`, since `summaries` was removed from that response in Claude API version `2026-10-21`.